Claude Code cloud sessions run in cloud VMs instead of on your computer, each starting from a fresh clone of a repository. Beyond surviving a closed laptop, they suit two other needs: running multiple tasks in parallel, and working on a repository you haven't cloned. No local setup is required. They depend on GitHub, which both pull request creation and repository cloning in Anthropic-hosted environments require. Pro, Max, Ultra, and Team plans can use them, as can Enterprise users with premium seats or Chat + Claude Code seats.